# Code review: a script that approves spend limit increase requests

A teammate submitted this shell script, which calls the Claude Admin API's Approve Spend Limit Increase Request endpoint. The goal is a $500.00 monthly per-user limit in an organization billed in USD.

```bash
resp=$(curl -s https://api.anthropic.com/v1/organizations/spend_limit_increase_requests/$SPEND_LIMIT_INCREASE_REQUEST_ID/approve \
    -H 'Content-Type: application/json' \
    -H "Authorization: Bearer $ANTHROPIC_API_KEY" \
    -d '{"amount": 500, "period": "monthly"}')
code=$(echo "$resp" | jq -r '.error_code')
spent=$(echo "$resp" | jq -r '.spend_summary.period_to_date_spend')
echo "Spent: $((spent / 100)) dollars"
```

**Comment 1: the amount is wrong twice.** `amount` must be a string, and it is counted in minor units, which are cents for USD. The intended body is `{"amount": "50000", "period": "monthly"}`.

**Comment 2: the error path is wrong.** Endpoint-specific codes are nested, so read `.error.details.error_code`. The one such code for this endpoint is `sandbox_egress_restricted`, delivered with HTTP status 403.

**Comment 3: integer arithmetic breaks on spend.** `period_to_date_spend` is a string in minor units that can have up to three decimal places, for example `"12050.5"`, because metered usage is not rounded to whole cents. It also reads `"0"` when the spend reading is temporarily unavailable, so a zero is not proof that nothing was spent.

**Comment 4: log more of the summary.** `spend_summary` describes the member's effective limit and also carries `actor`, `amount`, `auto_raise`, `currency`, `period`, `scope`, `source` and `spend_limit_id`. Print `currency` instead of hardcoding dollars. The object can be `null`.

Revised lines:

```bash
    -d '{"amount": "50000", "period": "monthly"}')
code=$(echo "$resp" | jq -r '.error.details.error_code')
echo "$resp" | jq '.spend_summary | {amount, period_to_date_spend, currency}'
```